Claude Sonnet 4.6 tended to be more mechanically precise at clicking in Anthropic's internal computer use testing, showing better spatial accuracy and fewer near misses, while Claude Opus 4.6 brought stronger reasoning. Sonnet 4.6 was also the more robust of the two when source images, such as 4K+ captures, required heavy downscaling. Anthropic reported these results in its May 13, 2026 guide "Best practices for computer and browser use with Claude".